Creating Airtable bases and their schema, working with the records in them, and sharing UI so that people can collaborate are three tasks a user might want Claude to handle. One plugin in the Claude plugin marketplace on claude.com lists exactly these tasks, and its description sums them up as making Claude fluent in Airtable. That plugin is named simply Airtable.